**Q: Thinking of having Claude Opus 5 run several helper agents on one project. Do they trample each other's changes? Anything to watch on the bill?**

Claude Opus 5 coordinates teams of subagents well. Subagents are the helper agents to which the main model delegates work. Cases of agents overwriting each other's work are few, and writer-verifier patterns, in which one agent produces work and another checks it, are effective.

Cost deserves attention, because Claude Opus 5 delegates more readily than prior models and delegation multiplies cost and time on small tasks. For cost-sensitive workloads, cap delegation. You can set deterministic limits on how many agents can be launched, or state explicitly which scenarios warrant handing work off.